**Surely an authentication problem is always a 401? My Compliance API client gets a 404 that says only `Not found`.**

Not on this API. A bare `Not found` means either that the request did not authenticate or that the path does not exist, and any endpoint can return it, list endpoints included. Typical causes are a missing key or a key of another type, such as a Developer API key (`sk-ant-api03-...`). Check that the `x-api-key` value starts with `sk-ant-api01-` or `sk-ant-admin01-`, then check the path.

The Security posture endpoint differs: a bare `Not found` from it does not mean that the request failed to authenticate. That endpoint and the organization settings endpoint answer a missing or wrong-type key with 401 `authentication_error`.